A property-appraisal consultant and a regional bank both use the Claude API to draft valuation summaries, and they would like to pay in different ways. The consultant works alone and wants to put the cost on the card in his wallet. The bank's accounts payable department would rather receive an invoice.

Which payment options are open depends on the type of account. A standard Claude API account accepts major credit cards, so the consultant buys credits on the Billing page of the Claude Console, `platform.claude.com/spending/billing`, where payment methods are also managed. Enterprise customers can arrange invoicing and other payment methods, which fits the bank. To discuss enterprise pricing options, the bank can email sales@anthropic.com. Whichever route an account takes, all payments are in USD.